**Troubleshooting: Claude Code settings changes that don't stick**

These messages can appear in the Claude Code CLI, the Desktop app and cloud sessions, because all three wrap the same CLI.

**Symptom:** `a settings change wasn't saved` or `couldn't turn on <plugin>`

Make two files writable: `~/.claude/settings.json` in your home directory and `.claude/settings.local.json` in the project. Then repeat the change. This fix has two exceptions. A settings file that another tool generates needs a separate remedy, and so does a file that isn't valid.

**Symptom:** `Turned off <rule> for now, but couldn't delete it from the settings file`

The rule is disabled for the moment, but its entry is still in the file. Find the settings file that lists the rule and delete the entry yourself.

**Symptom:** `Make this change again later: <path> could not be updated, so it applies to this session only`

Your change works in the session you have open and nowhere beyond it. Note the path in the message and redo the change later.

**Symptom:** `Claude Code couldn't read <path>, which another account owns`

Look for the words `It moved the file to` in the message. The path that follows them is where the file is now, and you can read it there with `sudo`. The moved file is not kept forever: a retention sweep deletes it, so copy out whatever you need before that happens.